Turn length, the number of tokens an agent generates in a single turn, was usually short in Anthropic's internal repository-task runs with a 128,000-token output cap. For Claude Opus 5.5, 0.56% of turns passed 16,384 tokens, none passed 64,000, and the longest was about 61,000. For Claude Fable 5.1, 0.46% passed 16,384 and 2 of 14,331 passed 64,000. For Claude Fable 5.2, 303 of 17,750 turns (1.7%) passed 16,384 and 7 passed 64,000, counting turns from attempts that were canceled and run again.